**I'd rather not pick a token limit at all. In Java, can I mark `maxTokens` as missing and send the Claude Messages request without it?**

No. The Anthropic Java SDK has `JsonMissing.of()` for forcibly omitting a required parameter, but only some required parameters can be dropped that way, and `maxTokens` on a Messages request isn't among them. Neither is `model`. Omit either one and an exception is thrown, whether you send with `create()` or with `createStreaming()`, so changing the method won't help. Give both real values:

```java
import com.anthropic.models.messages.MessageCreateParams;
import com.anthropic.models.messages.Model;

MessageCreateParams params = MessageCreateParams.builder()
    .maxTokens(1024L)
    .addUserMessage("Hello, Claude")
    .model(Model.CLAUDE_OPUS_5_6)
    .build();
```